**Budgeting infrastructure. Do we have to stand up a service for both Inference hooks and the Compliance API, or is each one just an API we call?**

Only the Compliance API is something you call. With it, your organization's own code makes requests to Anthropic's API to retrieve records for audit and export.

Inference hooks need a running endpoint, because Anthropic is the caller. That endpoint is the AI security server, an HTTPS service operated by your organization or by your security vendor. Anthropic sends it governed prompts before inference runs and waits for an allow or deny verdict, so it has to respond within the configured verdict timeout, which defaults to 5 seconds. Nothing gets installed on user devices.

Both features serve Claude Enterprise organizations. Inference hooks aren't available on Amazon Bedrock or Google Cloud.